**Thread (Claude Managed Agents multiagent sessions, beta)**

A thread is the context-isolated event stream in which one agent runs during a Claude Managed Agents multiagent session, a session where a coordinator agent delegates to subagents. Each thread holds its own conversation history. The model, system prompt, tools, MCP servers and skills used in a thread come from the config of the agent running in it. As a result, a coordinator and a subagent in the same session can use different models and different tools, even though they share a container and filesystem.